`AccountRootAdmin` is the first of three Allow statements in the sample KMS key policy (`"Version": "2012-10-17"`) for customer-managed encryption keys (CMEK) on Claude Platform on AWS. It grants `kms:*` to the root of the AWS account that hosts your organization:

```json
{
  "Sid": "AccountRootAdmin",
  "Effect": "Allow",
  "Principal": {
    "AWS": "arn:aws:iam::<AWS_ACCOUNT_ID>:root"
  },
  "Action": "kms:*",
  "Resource": "*"
}
```

The other two cover the service principal `aws-external-anthropic.amazonaws.com`. `AllowClaudePlatformOnAWSCrypto` allows `kms:Encrypt`, `kms:Decrypt`, and `kms:GenerateDataKey`, while `AllowClaudePlatformOnAWSDescribe` allows `kms:DescribeKey`. Both of these must carry an `aws:SourceArn` condition.